**Q: I've sat through plenty of AI trainings that were all slides and left me with nothing usable. Is Claude Academy's course for scientists any different? Do I make anything?**

You build three things in AI Fluency for Scientists (beta), and each is tied to your own work.

The first is a workspace in which Claude already knows your research, so you no longer have to explain it each time. The second is an agent that looks for new papers in your field and reports to you every week. The third is a benchmark made of five tasks, which shows whether a newly released model is better at your work.

Most of the 40 lessons are hands-on exercises in Claude.